Migrating a Vuetify v3 project calls for upgrade guidance and a view of the breaking changes in v4. An AI agent can request these with the tools `get_upgrade_guide` and `get_v4_breaking_changes`. Both belong to Vuetify MCP, the Vuetify ecosystem's official hosted Model Context Protocol server, which is listed as a plugin on the Claude marketplace.